**Build changes for tracing Claude calls in Java**

A Java build that should trace Claude calls with OpenTelemetry declares version 3.27.0 or later of the Anthropic Java SDK. With Maven the entry is:

```xml
<dependency>
    <groupId>com.anthropic</groupId>
    <artifactId>anthropic-java</artifactId>
    <version>3.27.0</version>
</dependency>
```

The Gradle equivalent is `implementation("com.anthropic:anthropic-java:3.27.0")`. Printing spans to the console in a project with no OpenTelemetry SDK yet takes two more artifacts, each at its latest Maven Central version: `io.opentelemetry:opentelemetry-sdk` and `io.opentelemetry:opentelemetry-exporter-logging`.